# Migration checklist: Claude Sonnet 4.6 to Claude Sonnet 5

Work through these items before switching Claude API traffic from Claude Sonnet 4.6 to Claude Sonnet 5. The first item prevents failed requests, and the others adjust behavior.

1. **Delete sampling parameters.** Any request that sets `temperature`, `top_p`, or `top_k` gets a 400 error from Claude Sonnet 5. Sonnet-class models did not have this restriction before. Move whatever tone or variety those parameters provided into system-prompt instructions.

2. **Expect more initiative.** In its default configuration, Claude Sonnet 5 is more agentic than Claude Sonnet 4.6. It calls tools sooner and more readily runs self-verification loops, in which it checks its own work.

3. **Check workloads that run without thinking.** A request with no `thinking` field runs with adaptive thinking on Claude Sonnet 5, whereas Claude Sonnet 4.6 ran it without thinking. Passing `thinking: {type: "disabled"}` turns thinking off, but Claude Sonnet 5 is then less inclined to call tools or consider a search. If the workload depends on tool calls, nudge the model explicitly in the system prompt.

4. **Try dropping forced status messages.** A rule such as "After every 3 tool calls, summarize progress" may no longer be needed, because Claude Sonnet 5 sends regular, higher-quality updates to the user over long agentic traces.

5. **Reread long-form output.** Prose style might differ on Claude Sonnet 5, as it can with any new model. Products with a defined voice should test their style prompts against the new baseline. A warmer, more conversational product can add this instruction:

```text
Use a warm, collaborative tone. Acknowledge the user's framing before answering.
```